`"aws"`, `"google_cloud"` and `"bedrock"` are values for `platform`, a setting in the `provider "anthropic"` block of the Anthropic Terraform provider. Each one switches the provider from the Claude API to a cloud platform. `"aws"` selects Claude Platform on AWS, `"google_cloud"` selects Claude Models on Google Cloud (Anthropic managed), and `"bedrock"` selects Claude Managed Agents on Amazon Bedrock. Every platform also has its own required arguments, which go in the same block, and the Terraform Registry lists every argument the provider takes.

```hcl
provider "anthropic" {
  platform             = "google_cloud"
  google_cloud_project = "my-project-id"
  workspace_id         = "wrkspc_01AbCdEf23GhIj"
}
```